**A tour of the pilot files in `/claude-api build-eval`**

In the `/claude-api build-eval` workflow, a pilot is a small batch of graded cases that the app owner reviews before approving the grading method. It is written to disk in the same shape as the full eval run:

```
.claude/hillclimb/<flow>/
  baseline/
    results.jsonl
    traces/
      <id>_rep0.json
```

`results.jsonl` holds the result rows, and `traces/` holds a trace file per case. Running the report builder on the flow directory yields `report.html`. The owner reviews the pilot in that report, not in a chat summary.

**Reading a case.** The route depends on which form of the report was built. The full viewer offers a Transcripts tab, where each case opens to the system prompt, every tool call and result, and the model's response, shown with the grade and the judge's reasoning. In the lite report, a case's row links to its trace file; the owner opens two or three and reads the exchange in them.

**Seeing artifacts.** Some cases involve more than text: input PDFs or images, generated HTML, SVG or plots, or files the model wrote. These must be viewable before sign-off is requested, since nobody can approve grading without having read its raw material. For the full viewer, fill the `attachments` slots and the artifacts render in the Transcripts tab. For the lite report, name the artifact paths in the handover message.

**Interpreting `expected`.** Most cases carry this field beside the input, and a reviewer should not assume it is the correct answer. A programmatic check keeps its literal target there, a pairwise comparison keeps the baseline response, and a pointwise rubric may keep per-case rubric text for the judge.